A home-repair advice app sends Claude one message per request through the PHP SDK:

```php
$message = $client->messages->create(
    model: Model::CLAUDE_OPUS_5_6,
    maxTokens: 1000,
    messages: [
        ['role' => 'user', 'content' => 'Why does my faucet drip?'],
    ],
);
```

The developer's to-do list has three items. Users should be able to ask follow-up questions. Standing instructions about tone should stop being glued onto every user question. The app should know why a reply ended.

All three line up with core patterns of using the Claude Messages API, the interface behind `messages->create`. Back-and-forth exchanges are multi-turn conversations, standing instructions are system prompts, and the explanation for a reply's end is a stop reason. The Claude Platform guide titled Using the Messages API teaches these three along with other core patterns, and they are used in every Claude integration.